**My app is chatty with its backend and I'm borrowing Anthropic's sample performance prompt for Claude Code. What network problems does it tell Claude to hunt for?**

The "Network & I/O" part of performance-optimization.md, the example slash command in Anthropic's CLAUDE.md guide dated November 25, 2025, names five. For a chatty app the first is the most relevant: excessive API calls, which the file ties to missing request batching. The prompt also has Claude check for the absence of a response caching strategy, large payloads sent without compression, static assets not served through a CDN, and a lack of connection reuse.

```markdown
### Network & I/O
- Excessive API calls (missing request batching)
- No response caching strategy
- Large payloads without compression
- Missing CDN usage for static assets
- Lack of connection reuse
```